Mei builds a reporting tool in Go that logs which packaged capability was attached to the container in each Claude reply. She upgraded her SDK, and a helper function that accepted `BetaSkill` and read its `SkillID` stopped matching the values she passed in.

Version 1.68.0 (2026-08-27) of the Anthropic Go SDK renamed that beta Messages type. The container skill reference, which holds `SkillID`, `Type` and `Version`, became `BetaContainerSkill`, and its companion type was renamed too:

```text
BetaSkill       -> BetaContainerSkill
BetaSkillType   -> BetaContainerSkillType
BetaSkillParams -> unchanged
```

The name `BetaSkill` was reassigned in that release to the Skill object returned by `client.Beta.Skills`, so the old name still exists but means something else. Mei changes her helper to take `BetaContainerSkill`. The code that builds her requests keeps `BetaSkillParams`, because the request-side type kept its name.